**I came across something called Grok Build on Claude Marketplace. What is it, exactly?**

Grok Build is listed on Claude Marketplace as an AI coding platform, and its listing carries the label "Powered by Claude". The listing describes it as designed for teams and agents to build software together, so human teammates and AI agents are both meant to work in it. The description breaks the workflow into three stages. Teams plan in shared projects, they scale the work with cloud agents, and they ship securely to production. Each of those stages matches a feature that the Grok Build listing describes in more detail: the Projects workspace, the cloud agents and the review agents.